Generating, implementing, and scoring trading signals is work that quantitative researchers increasingly give to fleets of agents. The same researchers also pass papers to Claude Code for replication and work with it against internal libraries and backtesters (systems for testing a signal on historical data). This account of quant practice comes from Anthropic's guide "The AI Investment Firm".